# Setup steps: a Claude Opus 5 agent that surveys a large paper archive

These steps apply to an agent on Claude Opus 5 that has to answer a question from several thousand technical papers. Claude's latest models are effective at locating information in many sources and synthesizing it, and the prompt shapes how well they do so.

1. **Define success.** Say what a finished answer contains, for example: "Name the leading explanations for the measured effect and cite the papers behind each."
2. **Ask for cross-checking.** Tell Claude to verify information against multiple sources.
3. **Give complex work a structure.** Anthropic's sample prompt for complex research is:

```text
Search for this information in a structured way. As you gather data, develop several
competing hypotheses. Track your confidence levels in your progress notes to improve
calibration. Regularly self-critique your approach and plan. Update a hypothesis tree or
research notes file to persist information and provide transparency. Break down this
complex research task systematically.
```

   The notes file or hypothesis tree keeps findings from being lost and lets a reader see the state of the inquiry. Taken together, these instructions help Claude move through a big corpus methodically while critiquing its findings as it goes.

4. **Describe any subagent tools.** A subagent is a specialized agent to which Claude can hand part of a task. If the agent has such tools, put the effort into clear tool definitions. An order to delegate is unnecessary, because Claude's latest models recognize suitable work and pass it on unprompted.
5. **Watch the volume of delegation.** Compared with prior models, Claude Opus 5 turns to subagents more readily. If the runs show excessive use, add explicit guidance about when delegation is and isn't warranted.